**Since Claude Managed Agents is beta, I assumed both the skill upload and the agent creation hang off `client.beta` in Python. Right?**

Only the agent call does. In the Python SDK you create a custom skill with `client.skills.create(...)`, and you create the agent with `client.beta.agents.create(...)`, passing `name`, `model`, `system`, and `skills`. The `skills` list can mix `anthropic` (pre-built) and `custom` (uploaded) entries:

```python
import anthropic
from anthropic.lib import files_from_dir

client = anthropic.Anthropic()

skill = client.skills.create(files=files_from_dir("example_skill"))

agent = client.beta.agents.create(
    name="Reporting Agent",
    model="claude-opus-5-6",
    system="You prepare slide decks from team reports.",
    skills=[
        {"type": "anthropic", "skill_id": "pptx"},
        {"type": "custom", "skill_id": skill.id, "version": "latest"},
    ],
)
```

The first call returns the `skill_*` ID that the second one references. On Amazon Bedrock the Skills API isn't used, and skills come from folders.